Run the same long-document tool call twice on the Claude API with streaming enabled and the output can look quite different. In one run, the client sees none of the large parameter until generation of it is complete, because the API is buffering and validating the value. In the other, unvalidated pieces start flowing as soon as Claude opens the parameter, and they tend to be longer, with fewer splits inside words. The second run is fine-grained tool streaming, produced by turning `eager_input_streaming` on for the tool.